Subscribers to a podcast script-writing tool are moved from Claude Fable 5.1 to Claude Fable 5 once they use up a monthly allowance. The developer has added a 400 handler and a backup of each transcript, expecting the switch to fail or to erase reasoning.

Neither safeguard is needed on the Claude API. Claude Fable 5 and Claude Opus 5 cannot read `thinking` blocks from Claude Fable 5.1, so the API leaves those blocks out of that call and does not bill the dropped tokens. As of 2026-09-03 the request returns 200 whether `prefix_mismatch_behavior`, the setting for edited histories, is `"error"` or `"drop_block"`.

The real cost is that the older model answers without Claude Fable 5.1's earlier reasoning. The loss covers that request only: the client's `messages` array is never edited, so the blocks remain in the transcript.